**Telling Claude whether a transcription is still going**

A podcast tool transcribes episodes in the background. Its author wants Claude to tell apart a job in progress, a finished job and a broken one.

Async tools on the Claude API express this through the `status` field of a `tool_result` block, which accepts three values:

| Value | What it says |
| --- | --- |
| `running` | The call continues and can receive more results. |
| `completed` | The call is over; equal to a block with neither `status` nor `is_error`. |
| `failed` | The call ended in an error; equal to `is_error: true`. |

When transcription starts, the tool loop answers immediately:

```json
{
  "type": "tool_result",
  "tool_use_id": "toolu_01",
  "content": "Started job 12. Transcription is still running.",
  "status": "running"
}
```

A later block with the same `tool_use_id` delivers the transcript or reports the failure. A request containing running or late results needs the wait tool in `tools`.